Unreleased rules for a new board game live in the system prompt of a publisher's playtesting agent. The developer marked the Terraform value as sensitive, saw the text vanish from the plan, and told the designers that Terraform no longer had a readable copy.

That conclusion goes too far. With the Anthropic Terraform provider, which is in beta, marking a value as sensitive hides it from plan output and does nothing more. Terraform still writes the value to its state, the saved record where everything configured is stored in plain text. Agent system prompts are among the Managed Agents values that state holds, so anyone who can read the state can read the rules.

The exceptions are write-only arguments, which Terraform sends to the API without storing: vault credential secrets, such as `token_wo`, and a deployment's GitHub repository token. A system prompt isn't one of them.